**A new teammate needs to be in one of our workspaces, and afterwards I'd like to double-check who's in there. How do I do both in Python?**

Both calls are on `client.beta.organization.workspaces.members`, a beta resource in the Anthropic Python SDK. To add the user, call `add(workspace_id, **params)`, which sends POST /v1/organizations/workspaces/{workspace_id}/members and returns a `BetaWorkspaceMember`. To check membership, call `list(workspace_id, **params)`. It sends GET on the same path and returns `SyncPage[BetaWorkspaceMember]`. In each case the workspace ID is the positional argument. In the example, `params` holds the request parameters for the new member.

```python
member = client.beta.organization.workspaces.members.add(workspace_id, **params)
members = client.beta.organization.workspaces.members.list(workspace_id)
```